The configuration flags in Claude for commerce, Anthropic's open-source blueprint for shopping and merchant agents, switch off systems that your business doesn't have. Turning a system off has two effects: the tools for it drop out, and so do its prompt lines. Setting these flags is one step in adapting the reference by hand, next to implementing the backend interface and setting the brand name, assistant name, and voice.